On her wall calendar, Priya, a wedding planner, has circled the day her Claude Pro subscription bills again. Her plan is to cancel that very morning, squeezing out every last day before she switches to an account under a different email address.

That timing is too late. To avoid charges for the next billing period, a Claude Pro or Max subscription has to be cancelled at least 24 hours before the next billing date. Priya should move her reminder earlier, then log in, click her initials or name in the bottom left corner, open Settings > Billing and click "Cancel" in the Cancellation section.

Waiting gains her nothing anyway: cancellation only takes effect at the end of the current billing period, and she can keep using Pro until then.